Of the three parts in a typical Claude Enterprise MCP tunnel install, `setup` is the one tied to a beta API. An MCP tunnel lets claude.ai members use a private Model Context Protocol (MCP) server as a custom connector. The `setup` component creates the proxy's server certificate and the certificate authority (CA) that signs it, and it uses the tunnel certificate API, which is in beta. The exception is an install that runs on your own certificates: in that case `setup` does not use the API.